**Filling in `case 404` and `case 429` for the Claude Go client**

*I inherited a Go file with an empty `switch apierr.StatusCode` after a Claude API call. Cases for 404 and 429 are stubbed out. What is each supposed to do?*

In the Claude API Go SDK, where `apierr` is the `*anthropic.Error` unwrapped by `errors.As`, the two cases mean different things:

```go
switch apierr.StatusCode {
case 404:
    // bad model ID / resource
case 429:
    // back off and retry
}
```

A 404 points to a bad model ID or resource, which includes a model that isn't available to your organization. It is not retryable, so surface it and fix the request. A 429 is rate limiting and calls for backing off, then retrying. One exception applies: a 429 caused by a monthly spend cap is not retryable.